An error handler that watches only HTTP status codes will miss the case where Claude declines a schema-constrained request on safety grounds. The Claude API answers such a structured outputs request with 200 and charges for whatever tokens were generated. The content may not fit the JSON schema, since schema constraints rank below the refusal message. What identifies the case is the `stop_reason` field, set to `refusal`.